An engineer on a pub-quiz generator has reached the step where her server sends a one-time approval code to `auth.claude.com`, so that venues can pay for their own Claude usage. She needs the server to prove who it is, and she fears that she'll have to switch to a particular identity vendor.

No particular vendor is required. For Claude Platform OAuth, a back end can authenticate its requests to `auth.claude.com` through Workload Identity Federation, presenting a token that its identity provider issued. Any OpenID Connect issuer is acceptable, so an existing one can stay, and guides exist for common identity providers. Linked billing, the feature she is building, lists such an identity provider among its requirements, alongside the OAuth app. Claude Platform OAuth is prerelease beta software that can change and might not suit production use.